A skeptical editor at a local-news site asks whether the Claude-powered headline-and-brief writer can really be prompted to write less without getting worse. The developer wants a number to cite and needs to describe it honestly.

One data point exists for output-token prompting, which means prompt wording that reduces how much Claude writes. A customer self-reported cutting output tokens by about 11% with quality flat or up. That figure is a practitioner report from a single customer, not a benchmark measurement, and the label should travel with it whenever it is quoted.

It gives the developer a reason to try the change, but it does not predict the newsroom's result. The next step is to run the shorter-output prompt on the site's own eval, compare quality with the current prompt, and show the editor the change in median reply length beside any saving.